The `create-key` command of the AWS CLI's `kms` service builds the key for customer-managed encryption keys (CMEK) on Claude Platform on AWS. It reads the key policy from `key-policy.json`, sets the usage to `ENCRYPT_DECRYPT`, and describes the key as "Anthropic CMEK".

```bash
aws kms create-key \
  --region <REGION> \
  --description "Anthropic CMEK" \
  --key-usage ENCRYPT_DECRYPT \
  --policy file://key-policy.json
```

Put the key's region, which is the workspace's region, where `<REGION>` stands before running it.